A partner reviewing a privilege motion looks up a cited case, finds that it is real, finds the quoted passage, and still senses that something is off. The privilege-log-review skill in the litigation-legal plugin of Anthropic's claude-for-legal repository has a name for this failure mode: a "misgrounded citation". The cite exists and the passage exists, but it doesn't support the proposition as stated.

Confirming that an authority exists will not catch the problem. The skill says the hardest errors are partial support, where an authority backs some of a proposition and leaves the rest uncovered. Its method is direct: read the proposition, read the source, and compare them element by element.

Citations that fail in this way get their own count in the skill's coverage report, flagged as misgrounded and listed separately from potential miscitations.